# Questions and answers: Claude Docs, Slides, and Design after beta

**When did these tools leave beta, and who can use them?**
Anthropic removed the beta label from Claude Docs, Slides, and Design on October 8, 2026. All three are available on every Claude plan, including Free.

**How much had they been used?**
By Anthropic's count, people had made more than 45 million docs, decks, and designs in Claude since the tools were introduced in every Claude conversation. Anthropic added that most of what it had shipped since then came from user feedback.

**Can several people edit the same item?**
Yes. A team and Claude can work together on one doc, deck, design, or dashboard.

**Can work be shared outside the organization?**
Slides, designs, dashboards, and animations can go to people outside the organization or to anyone who has the link. This depends on the admin allowing it.

**What did Anthropic list as ready for enterprise?**
Artifacts in Claude now support CMEK (customer-managed encryption keys), and admins decide which artifact templates their organization uses.

**Do exports keep their formatting?**
According to Anthropic, PowerPoint and PDF downloads look like what was made in the editor. Decks also go straight to Google Slides as editable files.

**Is editing possible on a phone?**
The Claude mobile app lets a user change a doc, deck, or design.